**How do I reuse a prompt in Claude in Chrome?**

*I finally got my Salesforce activity log format just how I like it. Do I really have to paste that long prompt in again every evening, or is there a smarter way?*

Save it as a shortcut, which is a stored prompt you can run again. In Claude in Chrome, click the shortcut icon below a successful prompt to save it. From there you have two ways to run the workflow. You can set a schedule for when it should run next, or you can trigger it manually by typing "/" and selecting the shortcut. For call logging, a good time to save is once the activity log format works for you.